Before emailing four hundred employees that Claude now works with their company login, a retail chain's IT lead wants proof that it does. The last step of Okta single sign-on (SSO) setup for Claude, on Team plans, Enterprise plans, and Console organizations, is a verification with up to two checks.

The first applies only if SCIM is enabled, meaning Okta provisions assigned people automatically, an option limited to Enterprise plans and eligible Console organizations. Her Enterprise organization uses it, so she checks the provisioning logs to confirm that people were successfully created in Claude.

The second applies with or without SCIM. She asks a store manager to act as the test user, complete SSO, and confirm landing in the organization's workspace.